**Claude Code IDE support**

Claude Code currently supports two families of IDEs. The first is VS Code together with its forks, including Cursor. The second is the JetBrains family, including IntelliJ and PyCharm. Microsoft Visual Studio is a different product from VS Code and is not on the list: no Claude Code integration for Visual Studio 2022 currently exists.